CloudTrail data events are the audit tool for deletes that roles make in an Enterprise Frontier Safeguards (EFS) S3 bucket on Claude Platform. Turn them on for the bucket, and each event names the role and its source identity; lifecycle expiry is absent from them. Separately, the bucket policy refuses any role whose name starts with `anthropic-efs-`, except pathless roles in the same account where that prefix is followed by the bucket's 20-character digest and a hyphen. Keep `anthropic-efs-` out of the name and path of your own roles, including the one running Terraform.